**Can Claude keep an eye on a noisy Slack channel and ping us elsewhere?**

Claude Tag can follow another public channel, or a thread in one, as long as Claude is a member of that channel:

```
@Claude follow #incidents and tell me here if anything mentions billing
```

Claude reads new messages there and acts in the conversation where you asked. It doesn't post in the followed channel. Those messages don't reach Claude while the conversation where you asked includes guests or is shared with another organization. To end a follow, ask Claude to stop following. One that you set up from a thread also ends once that thread goes 7 days without a new message.